A postdoc skims an interrupted worker's notes and realizes the whole argument was written out before the cutoff. Does it have to be thrown away because the file never finished? The plan brief of the math-proof plugin's siege skill makes one exception to its rule that partial files establish nothing.

The [GOAL] claim is the ledger line stating the run's headline target. If a partial file holds a complete written proof or refutation of that claim, the proof counts as "in hand" for the audit rule exactly as if the file were finished. The same applies to an earlier goal, since raised, that the audit rule still covers. The judge, the sub-agent planning the round, also writes the settled [GOAL] line with that query's stem, such as `round3_q2`, as its locator. Verify queries, in which workers check the written proof, then decide.